The project tag filter `tags[claude_project][key][]=value` in the Usage and Cost Analytics API (beta header `analytics-usage-cost-2026-08-24`) applies OR among values of one key and AND across keys. This example selects usage whose `region` is `emea` and whose `team` is either `search` or has no value, since an empty entry means no value for the tag:

```
tags[claude_project][region][]=emea
tags[claude_project][team][]=search
tags[claude_project][team][]=
```

With the SDK or `ant` CLI, the empty entry is an empty string. More than 20 tag values in total returns a `400` error. Filter keys and values can appear in request logs.